**The `claude_code` preset and prompt cache sharing in the Claude Agent SDK**

The `claude_code` preset gives a Claude Agent SDK session the system prompt that the Claude Code CLI uses, and the optional `append` property adds your own instructions at its end. By default the preset also embeds the session's auto memory location in the system prompt, ahead of the `append` text. Two sessions can therefore use the same preset and identical `append` text and still be unable to share a prompt cache entry, if their auto memory locations differ.